"Business process and operations" was the largest category in Anthropic's sample of Claude Cowork sessions from May 11–31, 2026, at 33.4%. It covered tasks such as pulling scattered updates into a single report, building onboarding checklists and reconciling spreadsheets. Anthropic explained the size of the category by noting that these tasks span many roles, with people in finance, HR and administrative jobs all likely to use Cowork for them.